A novel-drafting app has two home-made parts: a script that condenses old chapters when the conversation grows too long, and a second call that asks another model for plot advice.

The Claude Messages API (`/v1/messages`) has a feature for each. Threshold compaction, set through `context_management`, compacts on the server, and its results are returned and round-tripped statelessly through the API response. The advisor tool (`advisor`) returns the advisor model's output in the API response, and nothing is stored server-side afterward.

Both are eligible for zero data retention (Legacy ZDR and the beta EFS ZDR), and neither is eligible for HIPAA readiness. These values hold for the Messages API. In Claude Managed Agents, no feature is eligible for Legacy ZDR or HIPAA readiness, except self-hosted Managed Agents under Legacy ZDR.